**My orchestrator agent has `bash` "just in case." Is that wrong?**

I'm building on Claude Managed Agents (beta) with one agent that reads the web and another that edits records. What should the top-level agent be allowed to do?

**Answer:** Remove `bash`. In this three-agent design the top-level agent is called the lead. It is the agent that the session runs, and it holds no built-in tools at all. It reads your message and whatever the other two agents send back, and it hands a task to each of them. The lead names those two agents, the fetcher (which reads the web) and the writer (which changes files or records), in the `predefined_agents` list of its `subagents`. That list is `predefinedAgents` in Java and PHP, and `PredefinedAgents` under `Subagents` in C# and Go.